# Decision guide: Finance skills and connectors in Claude Cowork

Two choices come up when a finance team sets up Claude Cowork for close week: which skill from the Finance plugin to run, and which connector to add. A skill is invoked with a slash command. A connector lets Cowork work directly with one of the team's systems.

## Which skill fits the deliverable?

| You need | Finance plugin skill |
|---|---|
| Variances broken into their drivers, with narrative explanations and waterfall analysis | `/variance-analysis` |
| An income statement, balance sheet and cash flow statement, with period-over-period comparison and variance analysis | `/financial-statements` |
| The month-end close managed through task sequencing, dependencies and status tracking | `/close-management` |

The first two both involve variances, so decide by the output. Choose `/financial-statements` when the statements themselves are the deliverable. Choose `/variance-analysis` when you want the explanation of what drove the changes. That skill already knows how to compare periods and structure commentary.

## Which connector reaches the data?

| You need Cowork to | Connector |
|---|---|
| Pull GL (general ledger) detail, AP (accounts payable) aging or trial balances from the system of record | NetSuite |
| Read and write spreadsheets, generate slides or pull supporting docs from Drive | Google Drive |
| Build and edit Excel models with working formulas, or draft Word memos and PowerPoint decks | Microsoft 365 |

Set up any of the three by going to **Customize → Connectors** in Cowork. You control the permissions and access.